`DeleteSkill` on Claude Platform on AWS authorizes `DELETE /v1/skills/{id}`, the removal of a whole skill. This IAM action has no say over individual versions: `DELETE /v1/skills/{id}/versions/{version}` is authorized by `UpdateSkill`. Creation is divided along the same line. `CreateSkill` covers `POST /v1/skills`, which makes a new skill, and `POST /v1/skills/{id}/versions`, which adds a version to an existing skill, again requires `UpdateSkill`. The service prefix for these actions is `aws-external-anthropic`.